Building a searchable knowledge index for a consulting company on Claude Enterprise, a developer notices something odd. A consultant added a Word file to a claude.ai project, yet the project's attachment list reports its MIME type as `text/plain`.

This is expected in the Compliance API. An attachment whose `type` is `project_doc` is a plain-text document, always `text/plain`, with an ID that starts with `claude_proj_doc_`. The type includes documents, such as Word files, that claude.ai converts to text when they are added to a project.

To read the text, the indexer passes the `claude_proj_doc_` ID to the Get project document content endpoint. Download file content serves the other attachment type, `project_file`, which holds uploads such as PDFs. The request needs a Compliance Access Key carrying the `read:compliance_user_data` scope.